**Q: The uninstall said it succeeded, yet the JSON has `savedKept: "install_records_unreadable"` and the plugin's stuff is still on disk. Is something broken?**

The uninstall itself did succeed. After removing the plugin from that scope, Claude Code couldn't read back its list of installed plugins, so it had no way to rule out another installation at a different scope. It therefore left the plugin's options, secrets and data directory (`~/.claude/plugins/data/<id>/`) untouched.

The command's message lists what stayed and explains how to delete it, so follow that if you want it gone. The `savedKept` field in `claude plugin uninstall --json` results requires Claude Code v2.1.282 or later.